**Default models in the knowledge-wiki quickstart**

The knowledge-wiki quickstart in anthropics/claude-quickstarts builds a wiki from documents with Claude Managed Agents, and its recorded run kept the default models. Claude Haiku 5.5 powered the agents that read. Claude Sonnet 5.5 filled two roles: the lead agent, and the raw-documents baseline. That baseline is the comparison case, an analyst that searches the documents directly with no wiki.